**Retrieving conversation scorecards in Zoom IQ**

Scorecards for Zoom IQ conversations come from the Get conversation scorecards API, which is listed in a current form and a form marked [Deprecated]. The classic OAuth scopes reference in the partner-built Zoom plugin for Claude files both forms under the coaching permissions. These are `iq_coaching:read`, labelled "View your coaching information", and `iq_coaching:read:admin`, labelled "View all coaching information".